**Connectors tab in Claude Tag's Add dialog**

The **Connectors** tab belongs to the dialog that opens from **Add** under **Claude's access** on a Claude Tag place's page (the **Slack** page, a workspace's page, or a channel's page). It has two parts. First come the connectors that already appear on the **Claude's connectors** tab of **Claude's access**. Below them, under **Connect new**, are services you can connect for that place. Where you connect matters: a credential connected from a workspace's or channel's page is added to that place only, and one connected from the **Slack** page applies everywhere.